Going from one hardcoded tool call to an agent shaped for production means adding support for several tools, for tool calls made in parallel, and for tools that fail. After writing that logic by hand against the Claude API, a developer can replace it with the SDK's tool runner (`client.beta.messages.tool_runner()` in Python), which manages the call-and-respond loop internally. Anthropic teaches this progression with a calendar-management example in the tutorial titled "Build a tool-using agent".